# Questions and answers about the SEO & GEO & AEO Optimizer - Automations.app plugin

**I saw something called "SEO & GEO & AEO Optimizer - Automations.app" on claude.com. What is it, exactly?**

It is a plugin listed on the claude.com marketplace, and its full name is "SEO & GEO & AEO Optimizer - Automations.app". The plugin comes with 19 skills. Its listing groups their purpose under four headings: technical SEO, GEO, AEO, and AI search readiness. The tasks it names fall into site checks (such as sitemaps and schema), link work (backlinks and internal links), and content work (planning, article briefs, and short answers backed by sources). Optional Poptin guidance for leads and subscribers is also part of what the listing describes.

**I'm new to this and a bit lost on the order of things. Do I jump straight into the plugin's skills, or is there something I'm meant to do first?**

There is a suggested first step. The marketplace listing for SEO & GEO & AEO Optimizer - Automations.app says to begin with a website audit, which it describes as free, at https://automations.app/seo-optimizer/. The 19 skills come second in that sequence. In the listing's own words: "Start with a free website audit at https://automations.app/seo-optimizer/. Then use 19 skills for technical SEO, GEO, AEO, and AI search readiness." So the recommended order is the audit on the automations.app site first, followed by the plugin's skills.

**It covers the technical side too, right? Robots.txt, canonicals, that sort of thing?**

Yes. According to its listing on the claude.com marketplace, the SEO & GEO & AEO Optimizer - Automations.app plugin checks six technical aspects of a website: robots.txt, sitemaps, indexing, canonicals, site speed, and schema. Both of the items you mention, robots.txt and canonicals, appear on that list. These checks sit alongside the plugin's link and content tasks, and technical SEO is one of the four areas that the listing says its 19 skills address, together with GEO, AEO, and AI search readiness.

**I've run SEO audits for years, and my impression is that this Automations.app plugin only inspects a site and doesn't help with links or writing. Is that accurate?**

No, the listing claims more than inspection. For links, it says SEO & GEO & AEO Optimizer - Automations.app can audit backlinks and improve internal links. For content, it names three tasks: planning content, drafting article briefs, and writing "concise, source-backed answers." That makes five link and content tasks in addition to the technical checks of robots.txt, sitemaps, indexing, canonicals, site speed, and schema. These are the capabilities as stated on the plugin's claude.com marketplace page.

**Anything in there for lead capture?**

There is, as an optional part. The SEO & GEO & AEO Optimizer - Automations.app plugin includes Poptin guidance, and its claude.com marketplace listing says this guidance helps with two things: capturing leads and following up with subscribers who have opted in. The listing's wording is "Optional Poptin guidance helps capture leads and follow up with opted-in subscribers." Note the two qualifiers in that sentence: the Poptin guidance is optional, and the follow-up it describes is aimed at opted-in subscribers.